The formatting standards of the pitch-deck skill, in the Pitch Agent plugin of Anthropic's anthropics/financial-services GitHub repository, include a suggestion for displaying key metrics such as TAM, CAGR and projections: consider showing the relationships between values rather than listing them statically. Three techniques are named. Visual flow indicators are shapes (arrows, chevrons, connectors) that show progression. Size hierarchy means a larger font for primary metrics and a smaller one for labels. Spatial arrangement means positioning elements to show logical flow.